**I filtered the Activity Feed on `claude_plugin_` and `plugin_` prefixes and can't see any sharing activity. Where did it go?**

Your filter excludes it, because share events don't carry a plugin prefix. When a member of a Claude Enterprise organization shares a plugin in claude.ai, the Compliance API Activity Feed shows `role_assignment_granted`. When the share is withdrawn, it shows `role_assignment_revoked`. Add both names to the filter.

For the current state instead of the history, the Plugins API can read who a member has shared their own plugin with:

```
GET /v1/organizations/plugins/{plugin_id}/shares
```

That endpoint is read-only, so it reports shares but can't give or withdraw them.